**`SessionStore` adapters in the Claude Agent SDK**

A `SessionStore` adapter mirrors a session's transcript to durable storage. It matters in self-hosted deployments because the default local disk is lost on a restart, a scale-down, or a move to a different node. Use one for any session a user expects to resume. Reference implementations provide example adapters for an object store, a key-value store, and a database, and a conformance suite is available for testing an adapter you write yourself. In the TypeScript SDK, the adapter is passed as `sessionStore`:

```typescript
import { query, type SessionStore } from "@anthropic-ai/claude-agent-sdk";

declare const userInput: string;
declare const sessionId: string;
declare const sessionStore: SessionStore;

for await (const message of query({
  prompt: userInput,
  options: { resume: sessionId, sessionStore },
})) {
  // ...
}
```